Tool runner, refusal fallback middleware, MCP helpers: none of these three exists in Anthropic's beta Rust SDK for the Claude API, yet each has a replacement. Instead of a tool runner, which would drive the tool-use loop for you, write the loop manually. Instead of middleware that moves a refused request to another model, use server-side `fallbacks`; on a platform lacking `fallbacks`, retry on the fallback model in your own code. Instead of MCP (Model Context Protocol) helpers, use the MCP connector or declare the MCP server's tools as your own tools.